**Why does "grammar" come up when people discuss Structured Outputs on the Claude API? I thought it was only a formatting option.**

It comes up because Structured Outputs involves compiling a grammar and caching it. The feature does more than format: it enforces a schema on the output, and grammar compilation and caching are part of how the feature operates.

The setting that you use is `output_config.format`. When you evaluate Structured Outputs, look at three things together: how to use `output_config.format`, how the schema is enforced, and how the grammar is compiled and cached. Someone who says "grammar" in that discussion is talking about the third item.